**How does a user sign out of a plugin's MCP server?**

*I connected to a plugin's remote MCP server for my chats in Claude Desktop on 3P and want to log out now. If I disconnect, is my access killed on the server's side as well?*

For a sign-in made outside **Code**, open **Plugins**, select the plugin, open the server's page from its row under **Connectors**, and click **Disconnect**. Claude Desktop removes the sign-in from your device. Revocation on the other side is conditional: the app revokes the sign-in at the authorization server, the service that issued it, only if that server supports revocation. If you connect again later, that new sign-in registers a client with the authorization server again.